`ttlMs` is a numeric field that Model Context Protocol (MCP) 2026-07-28 results such as `ReadResourceResult` and `ListResourceTemplatesResult` inherit from `CacheableResult`. Through it the server hints how long, in milliseconds, the client MAY cache the response before fetching it again. Its semantics are analogous to the max-age directive of the HTTP `Cache-Control` header. For example, `"ttlMs": 60000` suggests one minute.